**Seedance R2V: two unwanted defaults in UGC videos**

Seedance reference-to-video (R2V), which the QuickDesign CLI lists under Seedance 2.0, has two off-target defaults for UGC (user-generated content) videos, according to the QuickDesign skill's reference file `no-music-no-subtitles.md` in the anthropics/claude-plugins-community repository. First, the model layers a music track under the voiceover. Second, when a prompt contains quoted speech, it burns hallucinated subtitles into the pixels of the video. The skill's authors say that both behaviors kill the authentic creator vibe, and they remove both with two short prompt lines.